`message.Accumulate(event)` folds one streaming event into a message under construction in the Anthropic Go SDK. The message begins as an empty `anthropic.Message{}` declared ahead of the loop, and the call is repeated for every event that `stream.Current()` returns. Its return value is an error, which the loop checks each time.

```go
message := anthropic.Message{}
for stream.Next() {
	event := stream.Current()
	err := message.Accumulate(event)
	if err != nil {
		panic(err)
	}
}
if stream.Err() != nil {
	panic(stream.Err())
}
```